**Worked example: a non-lawyer triages a demand letter with the ip-legal plugin**

Suppose a brand protection manager, who is neither a lawyer nor a registered patent agent, receives a cease-and-desist letter. The manager runs the cease-desist skill from Anthropic's claude-for-legal ip-legal plugin in receive mode:

```
/ip-legal:cease-desist --receive ~/Downloads/incoming-cd-acme.pdf
```

The letter names a date for compliance. Following the skill, Claude notes that date and treats it as not legally binding unless a specific statute gives it teeth. Letting it pass is still a decision, since the skill regards ignoring a stated deadline entirely as a choice rather than a default and notes that a filing usually follows silence, not the date itself. Claude also works out an internal decision deadline, typically by subtracting enough time to draft, review and approve a response, and flags it on the calendar.

With matter workspaces on, the memo is written to `<matter-folder>/cease-desist/inbound/<slug>/triage.md`; with them off, it goes at practice level. It opens with the work-product header that the plugin config sets for this role, then a privilege block. For this user the block reads "CONFIDENTIAL — NOT PRIVILEGED," a status that holds unless and until a licensed attorney reviews the memo. It cautions that forwarding the document as "privileged" before that review does not make it so and can harm the manager if the matter becomes contested.

The in-chat presentation closes with wording the skill requires verbatim:

> This is a triage memo, not advice. The strength assessment above is a first read based on the letter alone — it does not account for facts you haven't told me, registrations I can't verify, or jurisdictional issues. An attorney evaluates before you respond, decide to ignore, or commit to a path.

Because the manager is a non-lawyer, Claude adds the "find-an-attorney" routing paragraph from the skill's send mode.